**Operators for pull request filters**

A pull request filter on the GitHub trigger of a Claude Code cloud scheduled task combines a field, such as Title or Base branch, with an operator. Six operators exist: equals, contains, starts with, is one of, is not one of, and matches regex. The filter narrows which PRs start a new session. Cloud scheduled tasks, formerly routines, are in research preview, so their behavior may change.